**Q: We want a person to look at every shell command before it runs. I figured the auto permission mode in Claude Managed Agents covers that, since it can pause for approval?**

It doesn't, because `auto` is not a human checkpoint. The policy is written as:

```json
{"type":"auto"}
```

Under it, the server evaluates each call by looking at the tool, its input and the session so far, then does one of three things. It runs the call, denies it, or pauses for your approval exactly like `always_ask`. On a denial the agent gets an error tool result, and your client cannot override it.

A call the server judges safe runs before anyone sees it. Any tool that a person must review needs `always_ask`, which in your case means putting it on `bash`.